**A subagent gets no tools from an MCP server with `__` in its name**

Suppose you define a Claude Code subagent, a helper agent that runs in its own context, and it receives nothing from an MCP server whose name contains a double underscore, such as `reports__v2`. Look at the subagent's `tools` field first. An entry that stops at the server name matches zero tools from that server:

```yaml
tools: mcp__reports__v2
```

The fix is to write out the full server name after `mcp__` and end the entry with `__*`:

```yaml
tools: mcp__reports__v2__*
```